**Worked example: a small company sets up the Claude API**

Priya leads engineering at a company that has decided to build a product feature with the Claude API. Nothing has been set up yet, so she writes down what the project needs and works out where each item is handled.

*A way in.* Organizations that want to build with the Claude API create a Claude Console account, so Priya creates one for her company. She notes in the project plan that Anthropic's Commercial Terms of Service apply to the company's API access, and she reads them.

*An API key.* The developers ask where to get a key for the Claude API. Priya answers that keys are created in the Claude Console, and she creates one there.

*Her colleagues.* Two developers, Tomás and Wen, will work on the feature. Adding users to a team is done in the Claude Console, so that is where Priya adds them both.

*Payment.* The finance lead asks where billing for the API gets arranged. The Claude Console handles this as well, and Priya sets up billing in it.

Her finished checklist reads as follows:

- The Claude Console account is created, with API access subject to the Commercial Terms of Service.
- The API key is created in the Console.
- Tomás and Wen are added to the team in the Console.
- Billing is set up in the Console.